A full page can be used up by just 3 long Strategic Fit bullets plus 4 Integration Considerations bullets, which matters in an acquisition profile with a 2-page target. To catch this early, Claude is instructed to estimate the page count before rendering and, when those two parts take a whole page, to start by compressing the Strategic Fit bullets. The S&P Global tear-sheet skill's Corporate Development (Corp Dev) template labels this rule "Two-page discipline."